Caseworkers at a county benefits office tell Andre, the owner of their Claude for government organization, that spending seems frozen even though the shared pool of funds isn't empty. He wants to find out whether someone has put a limit on the office and lift it himself.

The **Billing** page in the organization admin portal shows the spend caps currently set on the organization. Andre finds a cap of $0, which pauses the organization's spending from the billing account, the funding pool that pays for one or more organizations in the tenant. He can read the cap on the Billing page but cannot change it there, because spend caps are set by the tenant administrator. His next step is to contact the tenant administrators and ask about the cap.